**Which of my linked images was too large?**

A Claude Messages request with three images given by URL can fail on size without saying which one is responsible. The API checks URL and file ID images once it has fetched their bytes, and the resulting message omits the leading location. Embedding the images as base64 changes this: the error then names the offending block by position, for example `messages.0.content.0`. This describes images marked with `"transformations": {"oversized_image": "error"}`, the setting that rejects an image instead of resizing it.